**Q: Which baselines should I run so I can tell whether a Claude advisor is worth it?**

Run two before building anything. An advisor setup has a cheaper executor model run the loop and consult a frontier Claude model on hard decisions, so the alternatives to beat are:

1. **The executor alone across effort settings.** Sweep effort and record score against cost per task.
2. **The stronger model alone.** Price it by cost per completed task on the same work.

On Anthropic's coding benchmark, the flagship advisor pairing landed about on the executor model's own effort curve, the line of score versus cost as effort rises. The advisor bought roughly what more effort did. Add the advisor only if it beats both baselines on your workload.